`IBOAttendee` is the interface of the Attendee role, which regular participants hold for breakout rooms in the Zoom Windows Meeting SDK. Its `GetBoName()` method returns the name of the breakout room the participant has been assigned to. `JoinBo()` then enters that room; it accepts no room ID, and its bool return value indicates whether the join succeeded.

```cpp
const zchar_t* roomName = attendee->GetBoName();
std::wcout << L"[BO] Your assigned room: " << roomName << std::endl;

bool success = attendee->JoinBo();
std::cout << "[BO] Join room: " << (success ? "OK" : "FAILED") << std::endl;
```